**Keeping parallel Claude Code sessions informed**

You might want a long test run to report to the terminal you are watching, sessions in separate worktrees of one repository to hear what landed, or a decision to reach another session without you explaining it twice. The session you need could even be on another machine or in the cloud. Claude Code covers all of these mid-task handoffs with cross-session messaging, which needs v2.1.224 or later on macOS and Linux and v2.1.234 or later on native Windows. Asking for a single notice when a session next goes idle or exits works only for sessions on this machine.